Looking at a Claude Console organization tells you nothing about how calls to Claude through Microsoft Foundry are retained, since its settings, including any kind of zero data retention (ZDR), don't govern those calls. Three things are decided at a different level: what Anthropic retains, whether legacy zero data retention (Legacy ZDR) is on, and whether the HIPAA configuration is enabled. For Foundry, that level is the individual Azure subscription.